To let Claude work on a document without handing it the names and other personal details inside, a user can have those details swapped for placeholders first and restored afterward in Claude's reply. Both the swap and the restoration take place locally, on the user's computer, so the text Claude is given is the placeholder version. The Claude marketplace plugin that does this is called Deid, and it needs the Deid application on a Mac.